`mouse_move` is a tool in the `computer` toolset of the Claude Messages API that moves the cursor to a specified (x, y) pixel coordinate. Its input type is `ComputerMouseMoveInput`. The tool's description limits when it should be used: "Use this ONLY to hover without clicking; otherwise use a click action directly." An input that moves the cursor to x = 640, y = 360 looks like this:

```json
{"coordinate": [640, 360]}
```